**Code review: PetWorld support bot with Claude API citations (Python SDK)**

The change calls `client.messages.create` on `claude-sonnet-5-5` with citations enabled. It has two goals: cite help articles whole, and flag one stale article. Both goals need a fix.

```python
article = {
    "type": "document",
    "source": {"type": "text", "media_type": "text/plain", "data": body},
    "title": title,
    "citations": {"enabled": True},
}
loyalty = {
    "type": "document",
    "source": {"type": "text", "media_type": "text/plain", "data": "WARNING: out of date. " + loyalty_text},
    "title": "Loyalty Program Details",
    "citations": {"enabled": True},
}
```

**Comment 1: wrong source type.** A plain text source is chunked into sentences. Whole-article citations call for a custom content document, whose source type is `"content"`:

```python
article = {
    "type": "document",
    "source": {"type": "content", "content": [{"type": "text", "text": body}]},
    "title": title,
    "citations": {"enabled": True},
}
```

**Comment 2: the warning belongs in `context`.** Joining it to `data` makes it part of the citable text. The `context` field carries extra information about a document that Claude can use in its answer but cannot cite. The Claude Cookbook attaches a warning to its loyalty program article in this way:

```python
loyalty = {
    "type": "document",
    "source": {"type": "text", "media_type": "text/plain", "data": loyalty_text},
    "title": "Loyalty Program Details",
    "context": "WARNING: This article has not been updated in 12 months. Content may be out of date. Be sure to inform the user this content may be incorrect after providing guidance.",
    "citations": {"enabled": True},
}
```

**Comment 3: message layout for many articles.** The Cookbook citations example, published March 14, 2024, offers a pattern to copy. A system prompt describes the support-bot role, the first user message has the list of document blocks as its content, and a second user message holds the question as a text block.